**Can a research grant of credits cover the Claude web app?**

A safety researcher who works with Claude both in the web app and through the API will find that Anthropic's free research credits cover just one of the two. API usage draws on the credits, while the Claude web app is excluded from them. This limit is a term of the External Researcher Access Program, through which Anthropic supports AI safety and alignment research that it considers high priority.